**Q: I've written MCP tools with pydantic `Field` annotations. The Claude Agent SDK's `@tool` is the same decorator under a shorter name, so I can paste my functions over, yes?**

No, these are two separate decorators from two SDKs. `@mcp.tool` belongs to the MCP Python SDK, and it derives the tool schema from the function signature, meaning your type hints and `Field` descriptions.

The Claude Agent SDK has its own `@tool` decorator for defining custom tools, and it expects an explicit `input_schema` argument rather than pydantic `Field` annotations on the signature. When you move a tool across, write its inputs out as that schema. In Python this can be a dict of parameter names to types, like `{"latitude": float}`, or a full JSON Schema dict.